**Firm-wide time summaries from PointOne through Claude are for admins, right?**

Yes. With the PointOne connector for Claude, requesting firm-wide summaries is a capability given to authorized administrators. PointOne is an AI-powered timekeeping and billing-compliance platform for law firms, and its connector gives Claude access to the workspace of the signed-in user, where summarizing time is one of the things Claude can do. The firm-wide view is the part tied to administrator authorization. An administrator's request, like every action taken through the connector, remains subject to that user's permissions, the firm's settings, ownership restrictions and ethical walls.